**`SearchFilters.attributes` and `search_policies` in a marketplace**

`SearchFilters.attributes` is where the seller appears as a search dimension in a shopping deployment of the anthropics/commerce-agents reference agents, and the components show that dimension. `search_policies` carries a related rule: when the platform's terms and a seller's terms differ, its results state whose terms they are. Both points come from the marketplace rules in Anthropic's commerce-merchant-operations skill and apply to shopping deployments.